Beta users of the Claude Code GitHub Action were told what Anthropic intended to build before `v1.0` through a short planning document. Two caveats came with that plan. The order of the listed items did not necessarily reflect their priority, and the whole list could change depending on user feedback and development priorities. This plan is the "Claude Code GitHub Action Roadmap", kept as ROADMAP.md in the anthropics/claude-code-action repository on GitHub.